**The computer use lock in Claude Code**

The computer use lock limits screen and app control in Claude Code to a single session at a time. A session acquires the lock when it performs its first computer use action, such as opening or clicking in an app on macOS. Finishing the task does not free it: the lock is held until that session exits. If a second session attempts computer use meanwhile, the attempt fails, and the error names the session that holds the lock. In the CLI, computer use requires macOS 14 or later and is in public beta on Team and Enterprise plans.